The "Invalid name" failure from `claude mcp add-from-claude-desktop` means a Claude Desktop MCP server has a name that Claude Code rejects, since Claude Code allows only letters, numbers, hyphens, and underscores. There are two fixes. Rename the server in `claude_desktop_config.json` using only those characters and rerun the import:

```bash
claude mcp add-from-claude-desktop
```

Alternatively, add that one server directly under a valid name with `claude mcp add` or `claude mcp add-json`.